When something goes wrong with Claude for Government and an administrator needs to report it, two channels are open. The administrator can get in touch with the agency's Anthropic representative, or can open the browser-based admin portal (the Claude for Government address plus `/gateway`), look at the footer, and use the link there labeled **Support**.